**Best cache breakpoint placement with threshold compaction**

*Q: Long system prompt, multi-hour agent sessions, several compactions per session on the Claude API. Where should the breakpoint go for the best hit rate?*

Add a `cache_control` breakpoint at the end of your system prompt. That caches the system prompt apart from the conversation, which is the part that changes when threshold compaction (beta header `compact-2026-01-12`) replaces older context with a summary.

With the breakpoint in place, two things happen at each compaction. The system prompt's cache entry stays valid and is read from cache. Only the compaction summary has to be written as a new cache entry. A long system prompt therefore stays cached across multiple compaction events in the same conversation. Without additional breakpoints, it would be invalidated and re-cached together with the summary.